The rulebook's §0 posture is the first thing that the Claude Code Migration Kit's `code-migration` skill has Claude check before running the stress test in `prompts/03-stress-test.md`. The rulebook is `migration/RULEBOOK.md`, drafted with the human in Step 1. If the posture shows a redesign migration, the skill says that the bakeoff is invalid. Claude substitutes adversarial design-doc review in that case and tells the human why.